**`agent_completed` (Claude Code `Notification` hook matcher)**

In Claude Code, `agent_completed` is the matcher that makes a `Notification` hook run when a background session ends, whether it finishes or fails. It carries one condition: it fires only while agent view is open. A `Notification` hook is a shell command defined in a settings file, and its `matcher` value chooses the notification type.

```json
{
  "hooks": {
    "Notification": [
      {
        "matcher": "agent_completed",
        "hooks": [
          { "type": "command", "command": "notify-send 'Claude Code' 'Claude Code needs your attention'" }
        ]
      }
    ]
  }
}
```